**Once I've turned an attestation's `action` into an OCSF `activity_id`, I can throw the original string away, right?**

Keep it. For an `org_security_control_attestation_updated` activity from the Compliance API, the mapping to the Open Cybersecurity Schema Framework (OCSF) 1.6.0 copies `action` unchanged into `unmapped.action` as well as deriving `activity_id` from it. The reason is that `changed` and `renewed` both translate to `activity_id` `3` (Update), with `type_uid` `300403`, so those numbers alone cannot show which of the two happened. With the string preserved, a renewal stays identifiable:

```json
{
  "activity_id": 3,
  "type_uid": 300403,
  "unmapped": { "action": "renewed" }
}
```

Make the copy for every `action` value, including ones such as `attested` that have an `activity_id` to themselves.